**I just paused an agent that was pushing to the wrong branches. On a self-hosted Claude Managed Agents server, how fast do Git and outbound access actually shut off?**

There is a short tail on both:

* Git transfers that go through the server end within about 10 seconds.
* The egress gateway can keep sending credentials for 1 minute.
* The egress gateway can hold connections open for 2 minutes.

To cut either kind of traffic sooner, stop the sandbox yourself instead of waiting out those windows. Do so for any sandbox you suspect before you unpause, too, because one that is still running can regain Git and gateway access.